**Q: I thought Claude Code was only for writing code. Can it actually help me study an unfamiliar codebase or protocol?**

It can, and the Claude Code team suggests several techniques:

- Have Claude generate a visual HTML presentation that explains unfamiliar code.
- Ask for ASCII diagrams, which are diagrams drawn in plain text characters, of new protocols and codebases.
- Build a spaced-repetition skill in which you explain your understanding and Claude asks follow-up questions to fill the gaps.

A skill is a reusable workflow that you define yourself, by adding a `SKILL.md` file under `.claude/skills/<name>/`. You can also enable the "Explanatory" or "Learning" output style in `/config` so that Claude explains the why behind its changes.